The Model Context Protocol (MCP) module of "Claude with Amazon Bedrock", a Claude Academy course, has eleven lessons followed by a quiz. Their titles are Introducing MCP, MCP clients, Project setup, Defining tools with MCP, The server inspector, Implementing a client, Defining resources, Accessing resources, Defining prompts, Prompts in the client, and MCP review. The Quiz on Model Context Protocol comes directly after the review lesson and closes the module.